**Q: We turned on strict sandbox mode in Claude Code. So anything I type after `!` is sandboxed as well, right?**

No, not as of Claude Code 2.1.260. That release, dated September 3, 2026, changed commands typed at the `!` bash-mode prompt to run outside the sandbox even when strict sandbox mode is on. Strict sandbox mode is this setting:

```
sandbox.allowUnsandboxedCommands: false
```

With that value in place, a command you enter yourself at the `!` prompt still runs unsandboxed, like typing into your own terminal. Don't count on strict sandbox mode to contain what you type there. The change was specific to commands typed at the `!` bash-mode prompt.